**No wait for cloud customers in July 2026**

A company that reached Claude through Microsoft Foundry, Google Cloud or AWS did not have to move to the Claude API to try the model released on July 24, 2026. Claude in Amazon Bedrock, Claude Platform on AWS, Claude Models on Google Cloud (Google managed) and Claude in Microsoft Foundry all offered it from that date. Counting the Claude API itself, that made five platforms for the launch of Claude Opus 5.